**One run of the `market-researcher` agent, from trigger to handoff**

This sequence follows a run of the `market-researcher` managed-agent template in Anthropic's anthropics/financial-services repository.

**Trigger.** A steering event starts the work. This agent's event has the form `Primer: <sector or theme>, angle: <text>`, and sample events come with the template in `steering-examples.json`. According to the template's README, a run can be kicked off by a research-queue event, or runs can be fanned out across a coverage map.

**Pipeline.** The sector or theme moves through a fixed chain: industry overview, competitive landscape, peer comps, ideas shortlist, research note.

**Reading outside material.** Third-party reports and issuer materials are untrusted, and the worker `sector-reader` is the only tier that handles them. It is limited to the `Read` and `Grep` tools and has no connectors. Its result is length-capped, schema-validated JSON.

**Output.** The worker `note-writer` produces the file `./out/primer-<sector>.docx`. If the request asked for slides, a `.pptx` file is also produced; otherwise the Word document is the deliverable.

**Handoff.** The ideas shortlist may surface a single name that should be modeled. For that case the agent emits a `handoff_request` addressed to `model-builder`. The script `scripts/orchestrate.py` takes the request and routes it as a new steering event.